A fund accountant receives valuation packages from general partners (GPs) every quarter. She has to run the numbers through a valuation template and then prepare reports for the fund's limited partners (LPs). She asks her platform team whether Anthropic has published an agent for that sequence of work.

It has. The Valuation Reviewer managed-agent template sits in Anthropic's GitHub repository anthropics/financial-services, in the directory `managed-agent-cookbooks/valuation-reviewer`. Its README describes the job in three steps: it "Ingests GP packages, runs valuation template, stages LP reporting." Those steps match her quarter, from the incoming packages to the LP reports.

The word "stages" marks a limit she should plan around. The README warns that LP reports require IR (investor relations) and CCO (chief compliance officer) sign-off outside this agent.